**Do easy and hard workloads follow the same path when searching Claude models and effort levels for lower cost, or do they split somewhere?**

They split at the very first probe. The model × effort walk starts at the entry cell, the highest cost-plausible new-generation tier at low effort, and checks it against a quality floor fixed in advance. Two measured migrations show the two outcomes. On the ordinary-workload eval, the entry cell passes at low effort, so the walk steps down to a cheaper tier. On the frontier-hard eval, the entry cell fails the floor, so the walk steps right to more effort, and the same tier's medium cell passes. That pass was only one point over the floor, inside run-to-run noise, so it needs a second run before counting.